To keep task commands on a proxy in a network that uses SOCKS, make your proxy auto-configuration (PAC) script give a `PROXY` or `HTTPS` entry for every host that needs proxying, or pin a proxy through managed configuration with `egressProxyUrl` or `egressProxyPacUrl`. Otherwise a host with only SOCKS answers from the script is reached directly, and OS settings that list nothing but a SOCKS proxy leave all hosts direct. The cause is that on macOS and Windows, the sandboxed shell where Claude Desktop on 3P runs task commands skips SOCKS proxies.